A landscape architect moved her "Garden Plans" project from claude.ai into Claude Desktop on third-party (3P), the mode where replies come from her firm's own inference provider. The project's page shows a folder, yet when she asks about its files in Chat, Claude can't read them.

This is expected after an import. When an import brings over a project, it puts a folder on that project, but in Chat Claude can't read the folder until she adds it to the project again. She does this once for each imported project, from the **Folder** row on the project's page, and then starts a new conversation in the project.

Her administrator can also limit which folders Claude reads.